Dele handles staff onboarding at an architecture practice and is writing a welcome guide for new hires. His draft tells them, in several steps, to hunt for the Claude app on their computer or phone and start it by hand. He would rather give people something to click or tap that takes them to the app.

Claude supports this on both kinds of device. Claude Desktop, the interface for accessing Claude on a computer's desktop, can be opened with a link. The Claude mobile app can be opened with a link as well. On mobile, Claude is available as Claude for iOS and Claude for Android.

For his guide, Dele can treat the two cases separately: a link that opens Claude Desktop for colleagues reading at their workstations, and a link that opens the Claude mobile app for those reading on their phones.